**How far along MCP filesystem operations for Resources are**

No target date and no named champion were attached to the Model Context Protocol (MCP) Filesystems Working Group's planned work as of the charter's last change on 2026-10-27. Everything on its active list stood at the "Ideating" stage. That list held two entries: taking up the proposal SEP-2571 with the person who wrote it, and a proposal of the group's own to develop, the SEP "Filesystem Operations for Resources".